**Two disclosures about untested CAD calls**

Estimators using Claude for Manufacturing are to be told when a result depends on connector calls that have not been run through the connector. One disclosure goes on the quote line every time a STEP file is imported (Path C1): that import is unverified and has never been run in the repo. The other is made at Gate 3, where the estimator reviews the draft, after a prior model has been adapted (Path B): the calls that open it, save it as new and check it is untouched have not gone through the connector. Both requirements come from the `rfq-to-quote` skill's design-step reference.